An alerting system might put a JSON document into the context it sends when triggering a Claude Code routine over HTTP. What reaches the routine is that document as a literal string, because no parsing takes place, and the same holds for any other structured format. This follows from the nature of the `text` request field on Claude Code's experimental routine fire endpoint, which is treated as freeform text.